**Shared settings that seem to be ignored**

Yuki joins a robotics team and clones its repository. A teammate says the project already pre-approves common commands and lists the team's plugin catalog. On Yuki's machine neither seems to take effect, and she suspects the settings file is broken.

The thing to check is workspace trust, the approval you give a directory in Claude Code's workspace trust dialog. Until you trust a directory, Claude Code holds back some of the content its repository supplies. Examples include two things from `.claude/settings.json`: project allow rules, which are permission entries that allow tool calls, and marketplaces, which are catalogs listing plugins.

Yuki should approve the directory in the workspace trust dialog once she is comfortable with what the repository contains. A non-interactive `-p` session runs without that dialog, so it is a separate case.